**`Elicitation` hook and `onElicitation` callback for timed-out MCP calls**

An `Elicitation` hook in Claude Code answers an MCP server's requests for input, and the `onElicitation` callback returns such answers in a TypeScript Agent SDK application. Both address the non-interactive mode failure in which a tool call times out with the server's question unanswered. Set up the hook, or make the callback return its answer before the call's time limit runs out. Another option is to run the task in an interactive session and answer the server's dialog yourself.